Marco manages access for a game studio. He added Claude Code to the programmers' permission set, confirmed that they are in the right group with their role set to "Custom," and still hears that none of them can use it.

On a Claude Enterprise plan, he should check the organization-level setting. An Owner or Primary Owner can toggle a feature on or off for the entire organization, and this toggle is the main switch. Custom roles, the permission sets that Marco edits, are the per-member switches underneath it. If a feature is disabled at the organization level, no custom role can grant access to it. Marco needs an Owner or Primary Owner to turn the feature on for the studio first, and then custom roles decide who gets it. Features forced on or off by Anthropic under the contract can't be changed in organization settings.